When a household has no investment policy statement (IPS) or stated risk tolerance on file, the drift analysis says so and notes that its figures are measured against the named reference only. Where an IPS does exist, the analysis instead gives the date it was last reviewed against the firm's cadence. Both outcomes are reported in the "Reference on file" flag of the drift-analysis template for the portfolio-rebalance-review skill in Claude for Financial Advisors.